`version` is optional inside an `agent_with_overrides` object, the form of `agent` that adjusts configuration for one Claude Managed Agents (beta) session. When present beside the agent's `id`, it selects that agent version as the base. When absent, the base is the agent's latest version. Any `model`, `system`, `tools`, `mcp_servers` or `skills` values in the object are then applied on top. This Python call builds on version 1 and clears its system prompt:

```python
session = client.beta.sessions.create(
    agent={
        "type": "agent_with_overrides",
        "id": agent.id,
        "version": 1,
        "system": None,
    },
    environment_id=environment.id,
)
```